**I keep losing chess games and can't tell where things went wrong. Is there a Claude plugin for that?**

Yes. Chess Analysis is a plugin listed in the Claude marketplace, and it is built for reviewing chess games that have already ended. You paste the finished game into the conversation, and Claude has Stockfish, a chess engine, check every move. The point of that move-by-move check is to show you where the game turned, so you can find the moment your position changed instead of guessing at it. The marketplace page for Chess Analysis has an "Add to Claude" link for adding the plugin.